**Computer use with Claude Mythos 5 on bedrock-runtime?**

*Is Mythos 5 supported for computer use on Amazon Bedrock (bedrock-runtime)? If not, what is?*

Claude Mythos 5 is not listed for the computer use tool on Amazon Bedrock (bedrock-runtime), although Claude Mythos 5.2 and Claude Mythos 5.1 are. Computer use gives Claude screenshot, mouse, and keyboard control of a desktop. On bedrock-runtime it is available in the Messages API for these models:

- Claude Fable 5.2, Claude Fable 5.1, and Claude Fable 5
- Claude Mythos 5.2 and Claude Mythos 5.1
- Claude Opus 5.6, Claude Opus 5.5, Claude Opus 5, and Claude Opus 4.8
- Claude Sonnet 5.6, Claude Sonnet 5.5, and Claude Sonnet 5
- Claude Haiku 5.5